A product designer runs brainstorming sessions where the team sketches ideas on a shared canvas in Zoom. He wonders whether Claude can reach those boards through a dedicated connection, separate from the one for meetings.

It can, through the Zoom Plugin for Claude in Anthropic's knowledge-work-plugins repository. The plugin bundles a connector named `zoom-whiteboard-mcp`, an MCP server (a Zoom-hosted service that supplies live tools) for Whiteboard-specific workflows. Its endpoint is `https://mcp-us.zoom.us/mcp/whiteboard/streamable`. Meetings and recordings go through a different connector, `zoom-mcp`.

The Whiteboard server reads its bearer token from its own environment variable, and the plugin's example shows a Zoom user OAuth access token as the value:

```bash
export ZOOM_WHITEBOARD_MCP_ACCESS_TOKEN="your_zoom_user_oauth_access_token"
```

After exporting it, he needs to restart Claude Code or re-enable the plugin.